In a HIPAA-enabled organization, a Claude Messages API request can be rejected with a 400 error because of a beta header it carries. Turning off thinking (having Claude answer without reasoning first) is eligible for HIPAA, but thinking titles fall outside that eligibility. The header to look for when such an organization sees the error is `thinking-display-titles-2026-12-01`.